**Fields of `mcp_tool_result`**

In a Messages API response, `mcp_tool_result` carries what a remote Model Context Protocol (MCP) tool returned through the MCP connector (beta). Its `tool_use_id` repeats the `id` of the `mcp_tool_use` block that made the call. Its `is_error` field flags an error result. Its `content` array holds `text` blocks, plus `image` blocks when the request gets images from MCP tools, which requires the `mcp-client-2026-11-21` beta header.

```json
{
  "type": "mcp_tool_result",
  "tool_use_id": "mcptoolu_014Q35RayjACSWkSj4X2yov1",
  "is_error": false,
  "content": [
    { "type": "text", "text": "Hello" }
  ]
}
```